**Q: Our advisory practice is looking at Zocks, and I was wondering which of its tools Claude would have for finding a client and pulling up their details. What are they called?**

Two of the eight tools on the Zocks listing in the Claude marketplace deal with contacts. One is `contacts_search_contacts` and the other is `contacts_get_contact_details`. Going by their names, the first searches contacts and the second gets the details of a contact. The listing gives the names without parameters or descriptions. Both carry the `contacts` prefix, which separates them from the Zocks tools that begin with `meetings` or `ai_results`.